Finance Toolkit is a plugin listed in the Claude marketplace. According to its listing, it gives AI assistants access to 200+ financial metrics, and those metrics are calculated transparently from raw financial statements. The listing contrasts this with another approach: the metrics are "not pulled from third-party endpoints." The marketplace page offers the plugin through an "Add to Claude" link.